**The Federated agent access page**

**Federated agent access** is a page under **Claude Tag** in the admin settings sidebar. Its **Authorization servers** section is where an OAuth 2.0 authorization server run by your organization gets connected, so that Claude can exchange identity tokens for your access tokens. Making the connection takes one of two roles: organization Owner, or admin with full Claude Tag management permission.